**Q: Our repo has a symlink to a shared directory elsewhere on disk. If Claude's file-writing tool gets an innocent-looking relative path through it, how do I stop the write?**

Resolve the path first, then test where it lands. A path in Claude's tool input is untrusted output, and it can leave the project through a symlink, `..` or an absolute path. In a manual Python tool loop:

```python
from pathlib import Path

ROOT = Path.cwd().resolve()

for block in tool_uses:
    args = block.input  # types already validated
    target = (ROOT / args["path"]).resolve()
    if not target.is_relative_to(ROOT):
        tool_results.append({"type": "tool_result", "tool_use_id": block.id,
                             "is_error": True,
                             "content": "path escapes the project root"})
        continue
    tool_results.append({"type": "tool_result", "tool_use_id": block.id,
                         "content": run_tool(block.name, {**args, "path": str(target)})})
```

`run_tool` is your own function. An escaping path gets the error result and nothing is written. An accepted call receives the resolved `str(target)`, not the original string. Schema validation does not perform this check.